During intake for a new engagement, a supervising attorney picked a stricter sensitivity level than usual and now wonders where the reasoning should be written down. The ai-governance-legal plugin in Anthropic's claude-for-legal repository offers three confidentiality levels for a matter: standard, heightened and clean-team. The matter-workspace skill's `matter.md` template ends with a section for the two stricter ones:

```markdown
## Notes on confidentiality

[If heightened or clean-team, describe why. Who may see matter files. Whether cross-matter context is permissible even if globally on.]
```

So a heightened or clean-team matter records three things there: why it has that level, who may see the matter files, and whether cross-matter context is permissible even if it is globally on. The global setting is the `Cross-matter context:` flag in the practice-level CLAUDE.md, which governs reading across matter folders.